Mei is building the front end of a tutoring app on the Claude API. Her interface needs to pass input into an ongoing piece of work, show what has already happened when a student reopens the page, and follow new activity as a feed.

In the Claude API beta, all three needs map to session events, which sit under a session's path. The placeholder `{session_id}` is the ID of the session in question.

```
POST /v1/sessions/{session_id}/events          Send Events
GET  /v1/sessions/{session_id}/events          List Events
GET  /v1/sessions/{session_id}/events/stream   Stream Events
```

Sending and listing share one path, and the HTTP method decides between them: `POST` sends events and `GET` lists them. Streaming is also a `GET`, but Mei has to append `/stream` after `/events`. A `GET` without that last segment reaches List Events instead of Stream Events.